**Does a new `user` message mean the user said go ahead?**

*My approval logic for a Claude Messages API agent is simple: if Claude proposes a deploy and a `user` message follows, the next deploy call is allowed. That predates our move to async tools. Still fine?*

That rule breaks with async tools. Claude can end its turn while a call is still at `status: "running"`, and your application can then send a `user` message that contains only late results, the `tool_result` blocks carrying finished outcomes. The user didn't write that message. Don't count it as approval of a risky call in Claude's next response. Allow the deploy only when your own records, filled from the approver, show that the approval passed.